**API tracing for Claude API refusals**

API tracing is a debugging aid for refusals, the Claude API responses whose `stop_reason` is `refusal`. With tracing, the span for a request contains two useful values: the refusal category and the model that served the request. If a request has been reworded and is still declined, the next step is to contact support and include the request ID. Instructions are at https://support.claude.com/en/articles/9015913-how-to-get-support.